Upgrading only part of a project to a newer Claude model is done by stating the scope in plain words. In Claude Code, the first prompt below covers one directory and the second covers two files:

```text
/claude-api migrate everything under src/ to the latest Claude Opus model
/claude-api migrate apps/api.py and apps/worker.py to the latest Claude Opus model
```

Writing `this project` as the scope covers the full codebase. All of these prompts run the `migrate` subcommand of the `claude-api` skill.